**My understanding is that the control inventory in the Operations plugin's compliance-tracking skill records who owns each control. True?**

True, and ownership is only part of it. The control inventory is one of four tracking components in the skill, which Anthropic publishes in anthropics/knowledge-work-plugins, and it has three tasks. It maps controls to the requirements of a framework such as SOC 2 or ISO 27001. It documents control owners together with their evidence. It also tracks control effectiveness. The other three components of the skill are the audit calendar, evidence management and gap analysis.